The MCP Progressive Disclosure Working Group, which studies how Model Context Protocol (MCP) primitives might be organized beyond flat lists, has three activities in scope:

- **Requirements gathering**: documenting use cases and constraints.
- **Pattern exploration**: testing and evaluating various approaches.
- **Proof of concepts**: maintaining a shared repository that holds reference implementations and experimental findings.